**Giving colleagues access to a Cowork project**

To let people in your organization see or modify a Claude Cowork project, assign them one of two access levels, "Can view" or "Can edit," either of which can be altered or revoked afterward. This is project sharing, offered on Team and Enterprise plans and matching how projects in Claude are shared. It excludes anything built on the new version of projects, which is in beta. Enterprise plans also have a beta for group sharing.